Leaving `inference_geo` out of a `model` override clears the agent's inference geo pin for that Claude Managed Agents (beta) session. The pin fixes the geography that serves model requests, and it lives in the `model` object that `agent_with_overrides` replaces in full. Once cleared, the session follows the workspace's `default_inference_geo`. Including `inference_geo` in the override's `model` object pins the session instead. Validation of the overridden value against the workspace's `allowed_inference_geos` happens when the session is created.